**LLM judge inconsistency on extra information**

An LLM judge, a model that grades another model's answers, can treat added information inconsistently. The recorded run of the Claude Cookbook retrieval augmented generation guide (July 2, 2024) shows this with Claude 3.5 Sonnet as judge. It usually accepted supplementary detail beyond the reference Correct Answer. On a question about ways to experiment with Claude, though, it marked the response incorrect for adding a method, following the Quickstart guide for API calls, that it could not verify against the Correct Answer.